**Q: PandaDoc plugin for Claude: what's it actually made of?**

Its Claude marketplace listing names two main parts. One is an MCP (Model Context Protocol) server, which the listing calls the "Official PandaDoc MCP server". The other is a set of ready-made skills, meaning prepared components aimed at particular jobs. The listing says those skills cover six areas: NDAs, quotes, approvals, follow-ups, renewals and contract registers. Together, the server and the skills support the plugin's stated purpose of creating documents, sending them for e-signature and tracking who has signed from an AI assistant.